A language-learning chat app has a newly tuned Claude prompt, and its developer has queued six eval runs covering every cheaper model and effort pairing, just in case.

The post-prompt re-probe in a cost-reduction search is smaller than that. It tests a single cell, meaning one model at one effort level, and does not re-open the search. The cell is either one effort notch lower or one tier lower at the effort that just passed.

Two outcomes are possible. If the cheaper cell passes the eval and costs less than the incumbent (the configuration currently chosen), it becomes the configuration that the final confirm run tests. If it fails or is not cheaper, the incumbent stands. The developer cancels five runs, fires one, and goes on to the confirm with whichever configuration remains.